An astronomy club's telescope-booking site needed one function changed. Claude Opus 4.6 made the change, then added docstrings and type annotations to every other function in the file, along with comments restating obvious lines. The volunteer reviewer had to hunt for the real edit.

Unrequested additions like these belong to the overengineering tendency of Claude Opus 4.5 and Claude Opus 4.6. Anthropic's anti-overengineering sample prompt has a documentation rule to add to the agent's instructions:

```text
- Documentation: Don't add docstrings, comments, or type annotations to code you didn't
change. Only add comments where the logic isn't self-evident.
```

The first sentence protects untouched code from all three kinds of addition. The second limits comments to logic that a reader couldn't follow unaided, so a tricky overlap check between bookings may still get a comment.